An onboarding script that invites new teammates to a Claude Console organization might look like a job for a Console Admin API key, since that key can call the Admin API and the Admin API handles members and invites. By default, though, the key can't send the invitation. Inviting members is classed as a sensitive action, and the default is that only one credential performs those: a token with the `org:admin` scope.